Token bucket is the name of the algorithm behind rate limiting on the Claude API. The rate limits in question are the maximum requests per minute (RPM) and tokens per minute (TPM) that come with an organization's usage tier. Detailed information about the algorithm, the limits, and the tiers is on the Rate limits documentation page at https://platform.claude.com/docs/en/api/rate-limits.